**The two uses of `content` inside `source`**

`content` shows up twice in the `source` object of a custom content document for Claude API citations, and the repetition is intended. The first use is a value: it is what `type` is set to. The second use is a key: it names the field whose value is the list of blocks.

```json
"source": {
  "type": "content",
  "content": [
    { "type": "text", "text": "First chunk" },
    { "type": "text", "text": "Second chunk" }
  ]
}
```

Each text block in that list becomes one citable chunk.